Arjun, a release engineer, added his company's plugin catalog to Claude Code pinned to a `stable` branch. A teammate merged a new plugin into the repository's default branch. Arjun refreshed the catalog, and the new plugin didn't appear.

Claude Code is behaving as designed. A marketplace added with a branch or tag `ref` stays on that ref: `claude plugin marketplace update` moves it to the latest commit of the ref, not to the repository's default branch.

```bash
claude plugin marketplace add your-org/your-marketplace#stable
claude plugin marketplace update your-marketplace
```

Here the update follows `stable`, so the new plugin shows up once it reaches that branch. To check which ref a marketplace is pinned to, Arjun can run `claude plugin marketplace list --json`, where pinned `github` and `git` sources carry a `ref` field.